A housing charity wants to stretch its grant by moving its policy-research assistant from Claude Fable 5.1 to Claude Fable 5.2, assuming the newer model is both cheaper and better. Anthropic's November 3, 2026 results on DeepResearch Bench II, a rubric-graded research benchmark, support only the first half. Fable 5.2 ran before its release, and these figures cover the 44 fully graded tasks at each effort level, the setting that trades cost for intelligence.

| Effort | Fable 5.2 cost | Fable 5.1 cost | Fable 5.2 score gap (95% interval) |
| --- | --- | --- | --- |
| `low` | $1.50 USD | $3.85 USD | -5.8 (-8.0 to -3.5) |
| `medium` | $2.20 USD | $4.77 USD | -7.0 (-9.3 to -4.8) |
| `high` | $4.86 USD | $6.10 USD | -4.7 (-6.4 to -3.1) |

All three intervals exclude zero. The developer should test the upgrade on the charity's own questions and decide whether the saving covers any drop in quality.